Owen, a release engineer, locked his team's Claude Code plugin catalog to one commit. A week later a linting plugin from that catalog had changed anyway, and he suspected the lock was broken.

The lock was working as designed. Setting a `github` or `git` marketplace's `ref` to a full commit SHA, which requires Claude Code v2.1.324 or later, holds the marketplace at that commit. Each plugin entry in `marketplace.json` has its own plugin source, though, which says where Claude Code fetches that plugin. An entry whose source is remote can still update while the marketplace stays put.

To stop that, Owen pins the entry as well. One way is the `sha` field, available on plugin sources of type `github`, `url`, and `git-subdir`. With `sha` set on the linting plugin's entry, both the catalog and that plugin are pinned.